Running a model older than Claude 4.7 on Amazon Bedrock from PHP constrains which SDK release the project can use. Versions 1.0.0 and later of the Anthropic PHP SDK send API version `2026-10-21`, and Bedrock accepts it only when the model is Claude 4.7 or newer. The fix is a Composer pin that holds `anthropic-ai/sdk` at 0.x, using the constraint `^0.61`:

```bash
composer require "anthropic-ai/sdk:^0.61"
```